**Q: What actually goes wrong if I write thorough instructions for an Agent Skill up front and test them afterward?**

You risk documenting imagined problems and anticipating requirements that might never materialize. Anthropic's guidance reverses the order: create evaluations before writing extensive documentation, so the Skill targets real problems. Begin by running Claude on representative tasks without a Skill and recording specific failures or missing context. Build three scenarios that test those gaps, and measure a baseline without the Skill. Only then write instructions, keeping them minimal: just enough content to address the gaps you identified and pass the evaluations. From there, run the evaluations, compare against the baseline and refine.